Nobody on the team may be watching the console when a daily review of sessions on a self-hosted Claude Managed Agents server turns up new high-risk activity or pauses an agent. To get a message in both cases, connect a mail server to your server; the connection is made a single time. This step, configuring the server for email, is what allows risk detection to send its alerts.